**Part of our fleet is still on older Claude Desktop builds. We opened port 443 to the Ubuntu hosts for the task virtual machine. Anything different for the old versions?**

Two version thresholds matter for the virtual machine that runs the shell commands of tasks in Claude Desktop on third-party (3P):

* **Versions before 19.9903.0** reach `archive.ubuntu.com`, `security.ubuntu.com`, and `ports.ubuntu.com` over HTTP on port 80, not over HTTPS on port 443, so your current rule doesn't cover them.
* **Versions before 19.28495.1** also check `deb.nodesource.com` over HTTPS, port 443, for the Node.js package list.

A device older than 19.9903.0 falls under both points, and one from 19.9903.0 up to but not including 19.28495.1 falls under only the second.